**Q: When a Claude model's safety classifier refuses a request, do I have to write my own retry loop to try another model?**

You don't. Claude Platform offers two ways to retry a refused request, and they differ in where the retry happens.

With server-side fallback, the Claude API does the work: it retries the refused request on a fallback model inside the same call, and you receive one response.

With client-side fallback, the retry runs in the Anthropic SDKs as a middleware, meaning code that hooks into the SDK's request and response handling. You list the fallback models, and the middleware retries the refused request on them.

Pick server-side fallback for a single call and a single response, or client-side fallback to have the SDK in your application handle it.